Months ago, a recruiter asked Claude in a private Slack chat to send her a summary every Monday. The hiring push is over and she wants the summary gone. She hears that IT will disconnect the Slack workspace from Claude next month and plans to let that clean it up.

That plan won't work. The weekly summary is a Claude Tag routine, a scheduled or run-once task set up in Slack. A routine that a member sets up in a one-to-one direct message belongs to that member's Claude account, so disconnecting the workspace doesn't delete it.

The direct route is to open the same direct message and ask Claude to delete the routine. If she were removed from the Claude organization instead, her direct-message routines would be turned off, which is different from being deleted.